# Attribution and payment are separate choices in Linked billing

Every request that an operator sends for a customer under Linked billing answers two questions: whose usage is this, and who pays for it? Linked billing is part of Claude Platform OAuth, a Beta Service whose endpoints, parameters and behavior can change and which might not suit production use. It lets a product's back end (the operator) charge Claude API requests to a customer's own Claude organization.

The first answer travels in the `anthropic-user-profile-id` header, which the SDK fills from its user profile parameter. The second travels in the `billing_policy` body field. An operator that wants to cover a request itself changes only the second answer, and the customer's profile ID stays in the header.

Operator payment has two spellings. Omitting `billing_policy` makes the `user-profiles-billing-2026-10-01` beta header optional, so the ordinary Python SDK method works:

```python
import anthropic

client = anthropic.Anthropic()

message = client.messages.create(
    model="claude-opus-5-6",
    max_tokens=1024,
    messages=[{"role": "user", "content": "Hello, Claude"}],
    user_profile_id="uprof_01HV9Z",
)
```

Naming the payer explicitly with `"self"` brings the beta header back as a requirement:

```python
message = client.beta.messages.create(
    model="claude-opus-5-6",
    max_tokens=1024,
    messages=[{"role": "user", "content": "Hello, Claude"}],
    betas=["user-profiles-billing-2026-10-01"],
    user_profile_id="uprof_01HV9Z",
    billing_policy={"type": "billing_policy", "bill_to": "self"},
)
```

Neither form is open to an organization that Anthropic has limited to billing customers. For such an operator, the Claude API refuses both requests with `linked_billing_required`, and the customer must be billed.

The payer is also invisible afterward. A billed request that succeeds comes back as a normal response, with nothing in it that names the paying organization. A developer who needs to confirm where a charge landed looks in the Claude Console.